A platform engineer's company authenticates Claude Code with mTLS, where the client presents its own certificate and key. A rotation job replaces those two files one after the other, and he would prefer that a running session not pick up files in the middle of that job.

By default, Claude Code re-reads the mTLS client certificate and key when an API request fails with a connection-level error, such as a connection reset or a TLS handshake error. Setting `CLAUDE_CODE_DISABLE_MTLS_RELOAD_ON_STALE_CONNECTION` to `1` stops that re-read, in Claude Code v2.1.232 or later:

```bash
export CLAUDE_CODE_DISABLE_MTLS_RELOAD_ON_STALE_CONNECTION=1
claude
```

With the reload disabled, Claude Code loads rotated files only when it next applies settings or at the next startup. A connection error alone no longer brings the new certificate into a running session.